The diff review template of the playground skill in anthropics/claude-plugins-official gives three steps for pre-populating a diff viewer with a specific commit. The first is to run this command:

```
git show <commit> --format="%H%n%s%n%an%n%ad" -p
```

The second is to parse the output into `diffData`, the template's array of files, hunks and lines. The third is to include the commit metadata in the viewer's header section.